Nothing moves on screen for a long stretch while a podcast show-notes agent opens transcript after transcript, and producers start refreshing the page. The developer's first idea is to tell the agent to report in after every lookup.

Anthropic's pattern for the Claude API is more selective. The tool-calling loop counts consecutive steps that showed the user nothing, and only after several of them does it add a turn-scoped system message, an instruction that lasts until the next user message. The reminder therefore arrives only when it is needed.

In Anthropic's Python example on `claude-opus-5-6`, a step is silent when it has neither text nor a progress update (a `thinking` block with text under `display: "updates"`). Five such steps trigger the reminder, and reminders stop after three if Claude stays quiet. The features are in beta and need `thinking-display-updates-2026-08-18` and `mid-conversation-system-clear-at-2026-08-21`.